# Test plan: search result support across cloud deployments

**Product under test.** A document question-answering library that customers run against Claude on different platforms. It sends retrieved passages as `search_result` blocks (a source, a title and text content that Claude can cite) and has two modes, one built on the Messages API and one on Managed Agents.

**Shared fixture.**

```json
{
  "type": "search_result",
  "source": "https://docs.company.com/guide",
  "title": "User Guide",
  "content": [{ "type": "text", "text": "Exports run nightly." }],
  "citations": { "enabled": true }
}
```

**Suite 1: Messages API mode.** Run this suite on all seven platforms, because each supports the feature through the Messages API with all models. The targets are the Claude API, Claude Platform on AWS, Amazon Bedrock, Amazon Bedrock (bedrock-runtime), Microsoft Foundry and both variants of Claude Models on Google Cloud.

**Suite 2: Managed Agents mode.** Send the fixture only inside a tool result, and gate the suite by platform:

| Platform | Run Suite 2? |
| --- | --- |
| Claude API | Yes |
| Claude Platform on AWS | Yes |
| Amazon Bedrock | No |
| Amazon Bedrock (bedrock-runtime) | No |
| Claude Models on Google Cloud (Anthropic managed) | Yes |
| Claude Models on Google Cloud (Google managed) | No |
| Microsoft Foundry | No |

**Configuration risks.** A setting keyed on cloud vendor is too coarse. "AWS" covers one platform with Managed Agents support for search results and two Bedrock platforms without a listing for it. "Google Cloud" splits by who manages the offering: Anthropic managed has both APIs, and Google managed has the Messages API only. Microsoft Foundry has a single entry, in which the Messages API serves all models and Managed Agents doesn't appear for this feature. The library should key its mode check on the full platform name.